Four vCPUs and 8 GiB of memory is the per-server size to provide when a self-hosted Claude Managed Agents deployment is regularly busy with agents started by agent-written scripts. Deployments that use the Files API need another 1 GiB on top. The trigger for this sizing is runs that frequently approach 128 concurrent workflow agents, the most one server runs under the default `scheduler.max_concurrent_turns`. The feature that produces these runs is dynamic workflows, which is in beta.